**I gave a subagent a custom inventory tool that my Java backend runs. How does my backend learn it was called, and how does the output get back?**

Watch the primary thread, the session-level event stream of your Claude Managed Agents (beta) session. The subagent's call is cross-posted there as an `agent.custom_tool_use` event, with `session_thread_id` identifying the subagent's thread.

Run the tool, then post a `user.custom_tool_result` event that identifies the call through `custom_tool_use_id`. In the Java SDK that field is `customToolUseId`. PHP spells it `customToolUseID`, and C# and Go use `CustomToolUseID`. The server routes the result to the subagent's thread for you. Don't confuse this with `user.tool_confirmation`, which uses `tool_use_id` and answers permission requests.